# Test plan: catching image resizing before inference with Claude's Token counting endpoint

**Risk under test.** A UI-location pipeline resizes images before sending them to the Claude Messages API. A new image source, or a move to a model on a different resolution tier, can restore server-side resizing with no visible sign. Blocks marked `"transformations": {"oversized_image": "error"}` are rejected when they would be resized, and the Token counting endpoint honors that field for embedded images exactly as Messages does, so most tests need no inference.

| # | Input | Endpoint | Expected result |
|---|---|---|---|
| 1 | Marked base64 image, 1920×1080, standard-tier model | Token counting | Rejected; target 1456x819 |
| 2 | Same image, high-resolution-tier model | Token counting | Fits without resizing |
| 3 | Marked screenshot that fits, plus an unmarked logo needing a resize | Messages | Logo downsized; each block follows its own setting |
| 4 | Image by URL or file ID | Token counting | Rejected; counting does not fetch such images |
| 5 | Marked oversized image by URL or file ID | Messages | Rejected after the bytes are fetched, with no position in the message |

Test 1 mirrors this 400 `invalid_request_error` from Messages:

```text
messages.0.content.0: image dimensions 1920x1080 exceed the maximum image size of a model named on this request and would be downsized to 1456x819; scale the image to at most 1456x819 or set the image's oversized_image setting to "downsize"
```

**Assertions to avoid.** Test 5 must not expect the `messages.0.content.0` prefix, since only embedded base64 images are named by position.

**Coverage gap.** Counting estimates cost from dimensions without fully processing the image. A passing count therefore does not prove that the image meets the Messages API's request limits, and the real request can still be rejected.